**Tool failures in the Claude SDKs' tool runner**

The tool runner in the Claude SDKs sends a failure inside a tool to the model as an `is_error` tool result. Such a failure isn't an SDK failure. Anthropic lists this among the rules on streaming and tools that the Claude SDKs share, in the CLAUDE.md contributor file of the anthropic-sdk-rust repository.